To narrate how a research project progressed, a scientist can repeat the loop "we wondered X → did Y → found Z → interpreted as W", moving from question to action to result to interpretation. To describe the project's new idea, the scientist names an angle: perturbation, measurement or theory, classed as logic or as technology. Both descriptions belong to the story structure in Integration and Synthesis, Skill 8 of the Bio-Research plugin's scientific-problem-selection skill.